**Design note: structuring skills and sub-agents in a Claude plugin**

A Claude plugin (available on the Pro, Max, Ultra, Team and Enterprise plans) is a group of files that can teach Claude a job. Skills carry its knowledge and workflows, and several design choices affect how well they work.

**Prefer several focused skills to one broad skill.** Narrow skills with specific descriptions tend to activate more reliably, and Claude composes multiple skills when a task touches several areas. Write each description to say what the skill does, when to use it and what it covers. A skill that fails to load when expected most likely has a vague description.

**Attach reference material to the skill.** Playbooks, compliance frameworks and pricing matrices can travel with a skill as supporting documents, and Claude loads them when relevant.

**Use inputs for scope.** One skill can serve multiple regions, because skills accept inputs. These two commands follow the same process with different scope:

```
/close-package North America
/close-package Europe
```

**Chain multi-stage work.** Skills can link to each other so that the output of one becomes the input of the next.

**Schedule what repeats.** A recurring skill can run as a scheduled task, and your criteria apply on every run.

**Give complex tasks to sub-agents.** These are specialized helpers, each with its own focus and a fresh context window, running either in parallel or in sequence. For account research, one could look into the company, another could pull records from the CRM, and a third could scan Slack for context.